**`agent.tool_execution` span in Office agents telemetry**

`agent.tool_execution` is a span type that Office agents (Claude's add-in for Excel, Word, PowerPoint and Outlook) send to a custom OpenTelemetry collector. One such span is emitted per tool call. Its parent is the `agent.stream` span, which represents a single API call to Claude, and its SpanKind is INTERNAL. It serves as the primary record of what actions the model took against the Office document. Custom collectors are available to Claude Enterprise organizations and to direct-provider deployments on Amazon Bedrock, Google Vertex AI or a gateway.